**A "fast mode" toggle that triggers a 400 error**

An app built on Claude Opus 4.8 might offer a toggle that swaps in this setting and leaves the rest of the Claude API request alone:

```json
{"thinking": {"type": "disabled"}}
```

The model accepts the value, yet the request can still fail with a 400 error. One cause is thinking block clearing left in `context_management`, which is rejected whenever thinking is off. The toggle should drop that clearing setting too.